When a task should continue after the computer is shut down, the fit is Cowork in the cloud. You can begin from Claude Mobile, Claude Desktop, or the web, and every task runs as a separate session. The exception is work that touches your computer's files, apps, or browser, which requires Claude Desktop to be open. It is unavailable to organizations with the HIPAA configuration applied. People arriving from Dispatch, the retired Claude Cowork beta, shouldn't expect every Dispatch feature to have a counterpart.